No method named `results()` is defined on `$client->messages->batches` in the Claude PHP SDK, so code that calls it to collect message batch output is wrong. A message batch is a group of Claude API requests submitted at once. Its results come from a single method, `resultsStream()`, which takes the ID of the batch and can be iterated with `foreach`.

```php
// wrong: $client->messages->batches->results($batch->id)

foreach ($client->messages->batches->resultsStream($batch->id) as $entry) {
    echo $entry->result->type, "\n";
}
```